Priya runs platform engineering at a logistics company. For months her scripts have managed the organization's Claude API settings with an Admin API key, so she reuses that key to list the organization's service accounts. The call is not accepted, and she wonders whether she mistyped something.

The key itself is the problem. Every Service Accounts endpoint of the Claude API, meaning everything under `/v1/organizations/service_accounts`, requires an OAuth access token that carries the `org:admin` scope. Admin API keys are not accepted there. The rule covers creating, listing, getting, updating and archiving service accounts, and also adding, listing and removing their workspaces.

To fix her script, Priya needs an `org:admin` token, which she can get by running:

```
ant auth login --scope org:admin
```

A workload identity federation rule is the other way to obtain one.